**What is the Code Modernization plugin, and would it be any use on an old COBOL system?**

Code Modernization is a plugin listed in the Claude marketplace on claude.com. It provides guided modernization for any legacy codebase, and COBOL is one of the examples its listing names directly. The other named examples are legacy Java/C++ and monolith web apps. Those are illustrations rather than a closed list, since the listing describes the plugin as applying to any legacy codebase. For a COBOL system, the plugin would produce an assessment, a map and the extracted business rules, then propose a plan for approval before an upgrade, a rewrite or a rebuild.